Nine repository variables are required for all GitHub Actions workflows of Anthropic's long-horizon coding agent demo to work in a new deployment. Four come from CDK outputs and feed `deploy-preview.yml`: `SCREENSHOTS_BUCKET_NAME`, `PREVIEWS_BUCKET_NAME`, `PREVIEWS_CDN_DOMAIN` and `PREVIEWS_DISTRIBUTION_ID`. That workflow also uses `APP_CDK_STACK_NAME`. Both `agent-builder.yml` and `stop-agent-on-close.yml` rely on `AWS_ACCOUNT_ID` and `AGENTCORE_AGENT_ID`, `issue-poller.yml` relies on `AUTHORIZED_APPROVERS`, and every one of the 5 workflows relies on `AWS_REGION`. The list appears in LEARNINGS.md of the archived riv2025-long-horizon-coding-agent-demo repository.